The "daily briefing" is a Claude Cowork task that Austin Lau, growth marketing lead at Anthropic, described on June 3, 2026. It runs every morning at 6am, with Claude Cowork connected to his Slack and Gmail. His prompt tells it to review unread emails and the channels he cares about, sort them into buckets, and produce a short report. That report contains a TLDR of what to look into, flagged emails grouped by type, channel summaries, and overnight product-related incidents that could have affected marketing.